**EFS ZDR: host, timing and storage location**

EFS ZDR, short for Enterprise Frontier Safeguards zero data retention, is a beta data handling arrangement for the Claude API. Its ratings in the feature eligibility tables are valid for `api.anthropic.com` and no other host. The arrangement starts applying once the organization's setup takes effect, not before. It also narrows the phrase "not stored", which here means that Anthropic doesn't store the data. Sealed Safety Data goes to storage belonging to the customer.